A city planner uploads a transport study full of charts and maps to her team's question-answering tool, which is built on Claude. References appear for statements drawn from paragraphs, but none ever points at a chart, and she files a bug with the developer.

The behavior matches a current limit of the Claude API citations feature. When a PDF is sent with citations turned on, its images are processed, but only text content can be cited at this time. The tool's document block, written for the Python SDK and sent to `claude-sonnet-5-5`, is already correct:

```python
{
    "type": "document",
    "source": {"type": "base64", "media_type": "application/pdf", "data": pdf_data},
    "title": "Transport Study",
    "citations": {"enabled": True},
}
```

Here `pdf_data` is the base64-encoded file. The developer can tell her to expect page-numbered citations for the study's written sentences and none that point to the charts or maps themselves.